**Q: I'm fairly new to LLM apps. If someone asks my Claude-based plant care assistant to write their homework, what is supposed to catch that?**

A screening step. For a non-promptable offering on Claude Platform, one where the product enforces limits on what end customers send or see, screening is among the guardrails that keep those limits working.

Use a lightweight model as a checker in two places. It examines what end customers send, and it examines what Claude returns. Anything outside the task gets declined, so the homework request is turned away, and so is a reply that has drifted away from plant care. Anthropic's guide "Mitigate jailbreaks and prompt injections" shows how to check what end customers send, which covers the request side of the screen.